# Pre-Launch Checklist: An Hourly Claude Managed Agents Job That Uses MCP Tools

This checklist is for an agent in Claude Managed Agents that calls MCP tools and runs every hour through a scheduled deployment, the feature that starts sessions on a cron schedule.

1. **Servers and toolsets are paired.** The agent lists its servers as `mcp_servers:[{type:"url", name, url}]`. Every server has a `mcp_toolset` tool entry that references it through `mcp_server_name`, and no toolset entry lacks a server. The total is 20 servers or fewer.

2. **Credential URLs line up.** MCP authentication runs through vaults, which hold third-party credentials. Compare each credential's `mcp_server_url` with the agent's `mcp_servers[].url`. Normalization means host case, a default port and a trailing slash can differ safely. A different path, subdomain or non-default port breaks the match.

3. **The vault is attached to the deployment.** Vaults are among the optional attachments, together with files, GitHub and memory stores.

4. **The budget is understood as per run.** A deployment's `budget` uses the session budget's shape and applies to each run separately, so it places no cap on cumulative spend across the day's runs. It can be cleared with `null` and set again later, which a session's budget does not allow.

5. **Downstream steps tolerate jitter.** To spread load, the real firing time varies by up to 15% of the interval between runs, with a minimum of 5 seconds and a maximum of 9 minutes. For an hourly schedule, 15% of 60 minutes equals the 9-minute maximum.